**Worked example: one platform, four languages**

A team maintains small tools in PHP, Ruby, Rust and Python and wants each to reach Claude Models on Google Cloud (Anthropic managed), the Anthropic-operated Claude API accessed through a Google Cloud project. The clients are beta, and each tool installs the latest SDK release.

The PHP tool installs two packages, `anthropic-ai/sdk` and `google/auth`, with `composer require anthropic-ai/sdk google/auth`.

```php
use Anthropic\GoogleCloud\Client;

$client = new Client();
```

Ruby also takes two installs, through `gem install anthropic googleauth`.

```ruby
client = Anthropic::GoogleCloudClient.new
```

Rust takes a different approach: a feature flag named `google-cloud` on the `anthropic` crate, added by `cargo add anthropic --features google-cloud`.

```rust
let client = anthropic::platforms::google_cloud::Client::from_env()?;
```

Python uses an extra on the `anthropic` package, spelled with an underscore: `pip install -U "anthropic[google_cloud]"`.

```python
from anthropic import AnthropicGoogleCloud

client = AnthropicGoogleCloud()
```

The spellings are easy to swap by mistake. The Rust feature has a hyphen (`google-cloud`) while its module path has an underscore (`google_cloud`). PHP's extra package is `google/auth`, and Ruby's is `googleauth`.

None of the four constructors above receives arguments, so the team sets `ANTHROPIC_GOOGLE_CLOUD_PROJECT` and `ANTHROPIC_GOOGLE_CLOUD_WORKSPACE_ID` in each tool's environment. From there, each client is used like the standard Anthropic client for its language, within the platform's feature limits.